**Am I right that the litigation-legal plugin won't vouch for citations unless I hook up a research tool first?**

Yes. The cold-start-interview skill of the litigation-legal plugin, part of Anthropic's claude-for-legal repository, tells users to connect a research tool before their first matter. Under the skill's instructions, Claude is to flag every citation as unverified when no research tool is connected. With one connected, Claude is to verify citations against a current database. How you connect depends on where you work. In Cowork, go to Settings → Connectors. In Claude Code, you authorize the tool when a skill prompts you for it.